**Q: I've shipped plenty of chat features, and now I need Claude to call my own functions. How deep does Claude Academy go on that?**

Look at "Tool use with Claude", a section of the Claude Academy course "Building with the Claude API". After an introduction and a project overview, its lessons cover tool functions, tool schemas, handling message blocks and sending tool results. Next come multi-turn conversations with tools, a lesson on implementing multiple turns, using multiple tools and fine grained tool calling. Two specific tools each get a lesson as well: the text edit tool and the web search tool. A quiz on tool use with Claude closes the section.